When Claude Platform on AWS rejects a cURL signature and gives no specific diagnostic, two values deserve a check. One is the region, which has to be the same in the signature as in the endpoint URL. The other is the SigV4 service name, which has to be `aws-external-anthropic`. Both sit in the `--aws-sigv4` option, written as `aws:amz:<region>:<service>`, so a `us-west-2` endpoint needs:

```bash
--aws-sigv4 "aws:amz:us-west-2:aws-external-anthropic"
```